An engineer on a school district's web team already sends the student handbook to Claude as an attached PDF, and parents now ask where each answer came from. He is looking for the setting that makes Claude return supporting passages. In the Claude API this is the citations feature, supported on all current Claude models. The switch is `"citations": {"enabled": True}`, and it belongs on the document content block inside the user message's `content` list. With the Anthropic Python SDK, where `pdf_data` is the base64-encoded handbook:

```python
content = [
    {
        "type": "document",
        "source": {"type": "base64", "media_type": "application/pdf", "data": pdf_data},
        "title": "Student Handbook",
        "citations": {"enabled": True},
    },
    {"type": "text", "text": "When does the school day start?"},
]
```

He passes this list as the message's `content` in `client.messages.create`. The feature will not return citations pointing to documents or locations that were not supplied as valid sources.